**Q: Funny pattern in our support bot: it's snappy all morning, we go quiet over lunch, and the first message afterward is noticeably slower. We have caching on with the Claude API. What gives?**

The cache entry most likely expired during the quiet spell. A prompt cache entry on the Claude API lives five minutes by default, and it is refreshed each time it is read. Steady traffic keeps renewing it, which explains the fast morning. The first request after more than five minutes of downtime pays for a cold prefix, meaning the model processes the shared start of the prompt from scratch before it can answer.

For gaps like that, you can pre-warm the cache on a timer inside its lifetime, or use a one-hour cache instead.